**Agentic analytics in ClickHouse Cloud only gives text answers, correct?**

No, the output goes beyond text. "Agentic Analytics" is the name that the ClickHouse Cloud listing in the Claude Marketplace gives to asking questions of your data in natural language, and what comes back can be answers, charts and artifacts, all drawn from live data. The capability runs on ClickHouse Agents, the feature built into ClickHouse Cloud and powered by Claude. It also covers more than one person's questions: with ClickHouse Agents you can ship agents that your whole team can use.